`stop_reason="pause_turn"` is a checkpoint in the Claude Messages API. With server-side tools such as `web_search`, `web_fetch` and `code_execution`, one API call can run many tool iterations internally and then return with this stop reason. The client appends the response content as an assistant turn and calls again, repeating until `stop_reason` is `"end_turn"`. In the Python SDK the append step looks like this:

```python
messages.append({
    "role": "assistant",
    "content": [b.model_dump(exclude_none=True) for b in response.content],
})
```